**Worked example: a construction list built without Apollo**

Suppose a business owner who sells to construction firms asks Claude for more companies like her current customers, and neither Apollo nor Clay is connected. The lead-finder skill in Anthropic's Small Business plugin handles this through web research. Its sourcing guide describes that route as slower and smaller but often higher in quality per row, since every company was actually looked at, and it tells Claude not to treat the result as degraded output.

**Finding companies.** For trades and construction, the skill points Claude to contractor license databases, permit filings and builder association rosters. Permit and license filings deserve particular attention here. The guide rates them the most underrated source for trades because they are public and dated, and because a filing is a buying signal in itself.

**Finding people.** With no data provider to supply contacts, Claude has four places to look. A firm's website may have a team or about page. Public filings may name its officers. An association member listing often includes a named contact. Responses to customer reviews are frequently signed by the owner.

**Checking each row.** A firm that appears on a builder association roster does not go straight onto the list. Claude first confirms that it still exists and still matches, by checking that its website resolves and that the business looks active. The guide notes that directories go stale and businesses close, and it warns that a list containing dead companies gets abandoned after the third bounce.